**Can I change what a tool returned before Claude sees it, if I'm using the tool runner?**

It depends on the SDK. The tool runner (beta) is the Claude SDK helper that runs tools when Claude calls them and manages the request/response loop. Modifying a result is useful for transforming output or adding `cache_control`, the field that enables prompt caching.

For `cache_control`, Go and Java set it on the inner content blocks that your tool returns. PHP has you build the `tool_result` block yourself and push it with `pushMessages()`. Ruby has you edit the last entry of `runner.params[:messages]`. Python offers `generate_tool_call_response()` and TypeScript offers `generateToolResponse()` to get the result for editing. The C# runner currently provides no hook to alter the `tool_result` block.